**Setting up the Adaption plugin in Claude means generating an Adaption API key and pasting it in somewhere, right?**

That step isn't part of it, because no API key is needed. The Adaption plugin for Claude uses OAuth, an authorization sign-in flow: you sign in with your Adaption account. You also choose which organization Claude can access. From there, the plugin connects Claude to your Adaption account so that you can prepare training data and fine-tune models from a conversation.